**Why Claude Desktop doesn't list your terminal sessions**

With nine terminal worktrees open and two desktop sessions, Claude answering in one desktop session reports just the one other. In Claude Desktop's Code tab, its view across sessions is confined to local, SSH, and WSL sessions run by the app, leaving out cloud, terminal CLI, and VS Code extension sessions even when they use worktrees of the same project. To have Claude message other Claude Code sessions, including those in a terminal, the separate feature is cross-session messaging.